**My code reads `worktreePath` from finished `Agent` tool results and sometimes the key isn't there. Bug?**

That's expected. In the `"completed"` output of Claude Code's `Agent` tool, `worktreePath` appears when Claude Code kept the subagent's worktree, and it tells you where to find it. If the worktree wasn't kept, the key is omitted.

`worktreeBranch` has its own condition: it's present when Claude Code created that worktree with git, and it holds the worktree's branch. In the Python Agent SDK you read both from `UserMessage.tool_use_result`, where "present when" keys like these are dropped if they don't apply, so test for each one before using it.